**How is Claude for Manufacturing supposed to get totals when a system returns results in pages, or hands back its own summary?**

Two rules in the plugin's shared file `absent-is-not-zero.md` apply. The first concerns calls that are constrained or paginated, meaning they return only part of the records. Such a call describes its own slice and never the whole, so totals must come from an unconstrained source or be labelled as partial. The second concerns summaries. When a payload contains both a summary and the rows that summary was computed from, the skill is told to total the rows. The guidance states the principle as "A summary is a convenience, not a source."